The Shopify plugin for Claude includes five tools for a store's collections. Its Claude marketplace listing gives their names as follows:

```
search_collections
get-collection
create-collection
update-collection
add-to-collection
```

The search tool, `search_collections`, uses an underscore and the plural form, whereas the other four are hyphenated and use the singular word "collection."